**Q: Running the Chat SDK × Claude Managed Agents quickstart, I see a tool called `repl` in the logs. I never turned that on. What is it, and which config entry switches it off?**

There is no entry for it. `repl` is the Managed Agents toolset's built-in programmatic tool calling: the agent writes short scripts that compose the tools you did enable, for example `await web_search(...)` in a loop, and those scripts run inside the same session sandbox. According to the quickstart's `skill.md`, it is not individually configurable. The per-tool `configs` names are these:

```
bash, edit, glob, grep, read, web_fetch, web_search, write
```

`repl` is absent from that list, so it appears in the logs without having been enabled.